A screenplay-feedback service first ran on Claude Fable 5.2, and its team wiki says, "If we set nothing, reasoning runs at high." Three cheaper models are now being added, and a new hire is about to copy that line for each.

The line is true only of Claude Fable 5.2. Adaptive thinking lets a model decide how much to think, steered by the effort parameter. On the Claude API, the other three look like this:

| Model | Thinking | Default effort |
| :-- | :-- | :-- |
| Claude Opus 5.6 | Adaptive (always on) | `medium` |
| Claude Sonnet 5.6 | Adaptive (always on) | `medium` |
| Claude Haiku 5.5 | Adaptive | `medium` |

All three default to `medium`, so requests without an effort value differ from Fable 5.2's `high`. Claude Haiku 5.5 lacks the "always on" label that Opus 5.6 and Sonnet 5.6 carry, so the wiki should not assume it.